Every night a script at Lena's company has an agent work through bug reports, and each morning she wants only the runs that a human should check. Scrolling the whole history takes too long. With the Claude Agent SDK for Python, she marks a run using `tag_session()` and later picks out marked runs from `list_sessions()`, whose results carry a `tag` field holding the user-set tag.

The nightly script tags the newest session, which is the first item because results are sorted by last-modified time, newest first. Her morning script loops over the project's sessions and compares `session.tag` with the label:

```python
from claude_agent_sdk import list_sessions, tag_session

# At night: tag the most recent session
sessions = list_sessions(directory="/path/to/project", limit=1)
if sessions:
    tag_session(sessions[0].session_id, "needs-review")

# In the morning: print the tagged sessions
for session in list_sessions(directory="/path/to/project"):
    if session.tag == "needs-review":
        print(session.summary)
```